**Briefing: the DeepIP connector for Claude**

DeepIP is an AI patent intelligence platform. Its connector is listed in the Claude marketplace on claude.com under the tagline "Patent search, file history, and litigation tools," and it gives Claude search and retrieval over patent and IP-legal (intellectual property law) sources.

*Patent material.* Through the connector, Claude can run keyword searches for prior art, search patents and their assignees, and retrieve the details of a patent. It can also look up prosecution file histories from the United States Patent and Trademark Office (USPTO), together with cited prior art.

*Material beyond patents.* The coverage extends to decisions of the USPTO's Patent Trial and Appeal Board (PTAB), telecom standards documents and non-patent literature. Case law is searchable too, including German federal case law, which the DeepIP listing also refers to as German RIS.

*Limits.* According to the listing, "Every tool on this connector is read-only retrieval." One point in the listing needs careful reading, because two of its statements differ. The opening summary says that the connector lets Claude "run DeepIP claim-chart workflows for signed-in users." The detailed description that follows says otherwise: "Claim-chart analysis, context creation, and document import are not available on this connector." A reader assessing DeepIP for claim-chart work in Claude should know that both sentences appear, and that the detailed description names claim-chart analysis explicitly among the three unavailable functions.